**Q: My coworker's Claude session list has a column called "Updated" and mine says "Last active." Are those different? And is it always the last time I used that device?**

They are the same field under two labels. Claude's Active sessions list, under Settings > Account, calls it "Updated," and the updated Settings layout calls it "Last active."

It is not strictly a record of use, though. The field shows when the session was last used or modified by a policy change. So the time on an entry can reflect either your most recent use of that session or a policy change that modified it, even where the label reads "Last active."